**How the Claude 3.5 Sonnet judge treated extra detail**

Claude 3.5 Sonnet served as the judge in the recorded end-to-end evaluation of the Claude Cookbook guide on retrieval augmented generation (RAG), published July 2, 2024. It compared each Generated Answer, the pipeline's output, with a reference Correct Answer, and it graded on substance. Different wording did not cost an answer its pass, and neither did added detail. Two conditions had to hold for a correct verdict: the answer contained the key information of the Correct Answer, and it did not contradict the Correct Answer.